The 3-statement-model skill from Anthropic's model-builder plugin gives Claude six Income Statement quality checks to perform after populating a template. Revenue figures match source data for historical periods. All expense line items sum to reported totals. The subtotals Gross Profit, EBIT, EBT and Net Income calculate correctly. Tax calculation logic is appropriate and handles losses correctly. Forecast drivers reference the assumptions tab, with no hardcodes. Period-over-period changes are directionally reasonable.